**Q: I'm setting up token refresh on an MCP OAuth credential in a Claude API vault. I have a client secret but see no field for it next to `client_id`. Where does it belong?**

It belongs inside `refresh.token_endpoint_auth`, the object that describes how the client authenticates to `token_endpoint`, the URL used to refresh the access token. On the beta endpoint `POST /v1/vaults/{vault_id}/credentials`, that object has one of three types:

- `"none"` means that the token endpoint requires no client authentication.
- `"client_secret_basic"` sends `client_secret` with HTTP Basic authentication.
- `"client_secret_post"` sends `client_secret` in the POST body.

The last two types require `client_secret`, 1 to 512 characters long. Choose the type that your token endpoint expects:

```json
"token_endpoint_auth": {
  "type": "client_secret_basic",
  "client_secret": "YOUR_CLIENT_SECRET"
}
```